A marketing analyst keeps her company's dashboards in Tableau and would like Claude to work with that data. Browsing the Claude marketplace, she finds a plugin with the product's name on it and wants to know whether it comes from the software company itself or from an outside developer who borrowed the name.

The listing answers this directly: the Tableau plugin, a connector in the Claude marketplace, is marked "Made by Tableau." The company that makes the analytics product is also the maker of the plugin. Tableau sums it up with the tagline "Helping agents see and understand data." That line is Tableau's own description of the plugin. To install it, she uses the "Add to Claude" button on the listing at claude.com/marketplace/plugins/tableau-connector, which opens in a new tab.